Replying to a paused tool call in Claude Managed Agents takes two values: which call, and what verdict. The first is simply the `ID` of the streamed event that paused, and the second is allow or deny. In Go (Anthropic SDK, beta) they become `ToolUseID` and `Result` of `BetaManagedAgentsUserToolConfirmationEventParams`. The program wraps the struct as `OfUserToolConfirmation` and passes it to `Events.Send` without leaving the `stream.Next()` loop.

```go
current := stream.Current() // the paused event
reply := anthropic.BetaManagedAgentsEventParamsUnion{
    OfUserToolConfirmation: &anthropic.BetaManagedAgentsUserToolConfirmationEventParams{
        ToolUseID: current.ID,
        Result:    anthropic.BetaManagedAgentsUserToolConfirmationEventParamsResultDeny,
    },
}
```